Binder Gauntlet describes hydrophobicity with two descriptor groups in its back-tests page. Sequence hydrophobicity covers GRAVY (mean Kyte–Doolittle hydropathy), the longest run of A/F/I/L/M/V/W/Y, the highest mean hydropathy over any 7-residue window, the number of 7-residue windows with mean ≥ 1.5, and the aromatic fraction (F, W, Y). Hydrophobic surface covers the share of unbound surface carried by F/I/L/M/V/W/Y, with alanine deliberately excluded, the largest hydrophobic surface region both unbound and with interface residues removed, and the hydrophobic share of the surface left exposed in the complex.